On the night shift, a technician at a bottling line sees a code flashing on the filler's display and has no idea what the maker says it means. The breakdown-diagnosis skill in Anthropic's Claude for Manufacturing plugin has an instruction for this moment. Claude is told to take the fault code that the machine is displaying, match it to the manufacturer's own troubleshooting tree in the manual, and cite the page. A troubleshooting tree here is the maker's diagnostic guide keyed to fault codes, found in the manual's PDF in the plant's document library. The page citation fits the skill's wider rule that every candidate cause carries the specific evidence behind it. With the page number in hand, the technician can turn to the maker's tree for that exact code and read it directly.